The page at claude.ai/customize/connectors is where you sign out of a claude.ai connector that you use in Claude Code. Open it and disconnect the connector. This is a different route from the one for other Model Context Protocol (MCP) servers in Claude Code, which you sign out of by selecting them in `/mcp` and choosing **Clear authentication**.